If Claude Code keeps asking about a project's conventions, the fix is to give it a `CLAUDE.md` file. A developer does not have to write that file from nothing, because Claude Code can generate it from the repository itself, after which the repeated questions about conventions stop. The command that produces it is `/init`:

```
/init
```